**Why a second API request knows nothing about the first**

A developer who sends two requests to Claude in a row will find that the second one carries no trace of the first. Nothing from the earlier exchange was kept, neither the user's message nor Claude's reply. This behavior comes from the stateless design of the Anthropic API: messages are not stored by the API or by Claude, and each call stands entirely on its own.